Dispatchers at a bus depot use a maintenance assistant on Claude Opus 5.6 that links a parts-catalog MCP server partway through a chat. Its developer doesn't want the server asked for its tools on every later turn and starts sketching a custom cache.

The Messages API already covers this in its beta for adding an MCP connector server mid-conversation. The response includes an `mcp_tool_listing` block, which records the tool list that the API fetched. Return the assistant message unchanged, with that block included, and the API uses the recorded list instead of querying the server again. In Python:

```python
messages.append({"role": "assistant", "content": response.content})
```

Keep sending both beta headers on those later requests: `inline-tools-2026-09-15` and the single `mcp-client` header in use, `mcp-client-2026-09-15` or `mcp-client-2026-11-21`. A developer who prefers to decide the list directly can pin the MCP server's tool list.